**Saving a place for Claude Code to run**

To reuse your computer, an SSH machine or the cloud for later sessions in Claude Desktop's Code tab, you tell Desktop where Claude runs and save that choice. The location comes from the **Runs on** dropdown (**Your computer**, **SSH**, **Cloud**) or from tabs (**Local**, **SSH**, **Cloud**). Choosing SSH adds two more choices: a connection and a remote folder. **Create environment** or **Add environment** stores the result. All of this happens in the **New environment** dialog, listed last in the environment selector's menu when the prompt box isn't centered in the window.